**Decision guide: does the Etherscan connector for Claude fit the task?**

Two questions help settle whether the Etherscan connector from the Claude marketplace suits a blockchain job.

**Does the task read data or change it?** The connector is for reading. Its listing says that every tool is read-only and retrieves public blockchain data. No tool signs a transaction, moves funds or modifies state. A job that involves sending a payment or altering a contract's stored values is outside what this connector does.

**Is the network covered?** The connector works through the Etherscan API V2, which it uses to reach 60+ EVM chains, meaning blockchains compatible with the Ethereum Virtual Machine. Ethereum, BNB Chain, Polygon, Arbitrum, Optimism and Base are among them. All are served through a single endpoint, so a question about Polygon and a question about Base go to the same connector.

When the task only reads data and the chain is covered, it can be compared with the uses that the listing suggests:

- investigating wallets and transactions
- inspecting and auditing contracts
- tracing token flows
- monitoring gas, the fee for running transactions
- answering onchain questions in plain language

The listing presents these uses as available "across every major EVM network from one connector."